The scientific founder of a biotech startup is preparing for a board meeting. She needs an illustrated summary of published work on a disease, and she needs a first look at which molecules and targets are worth pursuing.

Two common workflows in Anthropic's Bio-Research plugin fit these tasks. Each step refers to a tool category, written as a placeholder beginning with `~~`.

The Literature Review workflow searches the `~~literature` database for papers, accesses full text through `~~journal access`, and creates figures with `~~scientific illustration`.

The Drug Discovery workflow searches the `~~chemical database` for bioactive compounds, uses the drug target database for target prioritization, and reviews clinical trial data.

The first workflow serves her illustrated summary, and the second serves her look at molecules and targets.